# Worked example: reading the response from Create Tunnel Certificate

In the Claude API, a successful call to `POST /v1/tunnels/{tunnel_id}/certificates` returns status 200 and a `BetaTunnelCertificate` object, which describes a certificate authority (CA) certificate attached to a tunnel. The endpoint is part of the Tunnels API, a research preview that requires `anthropic-beta: mcp-tunnels-2026-06-22` and may change without a deprecation period.

This sample shows all seven fields with placeholder values:

```json
{
  "id": "id",
  "archived_at": "2019-12-27T18:11:19.117Z",
  "created_at": "2019-12-27T18:11:19.117Z",
  "expires_at": "2019-12-27T18:11:19.117Z",
  "fingerprint": "fingerprint",
  "tunnel_id": "tunnel_id",
  "type": "tunnel_certificate"
}
```

Four questions cover the object.

**What is it?** The `type` field is always `"tunnel_certificate"`. The `id` field uniquely identifies the certificate, and a real value begins with `tcrt_`.

**Where is it attached?** The `tunnel_id` field names the tunnel that the certificate is registered against.

**Which certificate is it?** The `fingerprint` field is a SHA-256 fingerprint, written in lowercase hex and computed over the certificate's DER encoding. A hash of the PEM text that you uploaded is a different value.

**What is its timeline?** Three fields use RFC 3339 datetime strings. Registration time is in `created_at`. Expiry time is in `expires_at`, which is `null` for a certificate that does not expire. Archive time is in `archived_at`, which is null as long as the certificate is in the tunnel's trusted set.

Taken literally, the sample would describe an archived certificate, because its `archived_at` holds a timestamp instead of null.